**Q: Claude Code says `That doesn't look like the full code` when I paste my login code. I've been copying just the part before the `#`, since I figured the rest was URL junk.**

The `#` in the middle belongs to the code. Go back to the browser, copy the whole login code including the `#` and what follows it, and paste it into Claude Code again.

A related message is `OAuth error: Invalid code. Please make sure the full code was copied`. It means the login code either expired or was truncated during copy-paste. Press Enter to retry, and complete the login quickly once the browser opens. If no browser opens automatically, type `c` to copy the full URL.